A university student is sorting out several Python installations on a laptop and has Claude Code find out which executables are on the path. Partway through, a permission prompt appears for a `which` command that carries an unusual flag, and the student wonders whether the permissions got misconfigured.

Nothing is broken. Claude Code 2.1.319 (November 6, 2026) changed the Bash tool, which runs shell commands for Claude, to ask for permission before running `which` with flags outside a lookup/display set. The flags decide it: the change targeted those that fall outside that set.

The student reads the full command in the prompt, looks at the flag, and approves or rejects it. Running `claude --version` shows whether the installed version is 2.1.319 or later.